Having a parent organization opens a second read path to Safety Cases on Claude Platform, besides the Console Admin API key. In an organization that has a parent, and where the beta Safety Cases API is available, certain keys can read that organization's Safety Cases and Safety Notices, though never those of any other organization. The keys that qualify are the ones holding the `read:org_audit` scope.